# Self-check: Compliance API responses that are easy to misread

Decide whether each statement is true, then read the answer.

**1. An `error.type` of `invalid_request_error` proves that the request was malformed.**
False. A 409 Conflict carries the same type as a 400. In a 409 the request is valid and authorized, and the obstacle is the resource's current state. Branch on the HTTP status code.

**2. A 404 from `GET /v1/compliance/organizations/{organization_id}/settings` shows that the organization doesn't exist.**
False. The `not_found_error` saying the organization was "not found in this organization's hierarchy" is deliberately identical for an organization outside your key's coverage, an ID that isn't a valid UUID, and a parent organization for which the endpoint isn't enabled.

**3. That settings 404 can be narrowed down without reading the body.**
True. Check the ID against List organizations. If it is a known-good ID and the 404 continues, the endpoint hasn't been enabled for your parent organization, and your Anthropic representative is the person to contact.

**4. Every 429 means that the organization sent too many requests.**
False. The local session messages endpoint might answer "Server busy reading large transcripts" with a 429 when a session is very large. No rate limit and no limit on your organization is involved.

**5. A client can see its remaining budget before it is refused.**
True. After the API key authenticates, `anthropic-ratelimit-requests-limit` gives the per-minute budget, `anthropic-ratelimit-requests-remaining` gives what is left in the window, and `anthropic-ratelimit-requests-reset` gives the RFC 3339 time at which the full budget returns.

**6. Those headers always describe the shared budget.**
False. Security posture, and the remote session list with `order_by=updated_at`, can report their own limit in them.